The character index range is the location format that the Claude API's citations feature uses for plain text documents. Citations are references from a claim in Claude's answer to the supporting part of a supplied document. The range is 0-indexed, so the first character of the document has index 0, and the end index is exclusive. Before any citation is produced, the API chunks the plain text content into sentences, which are the smallest pieces that Claude can cite from this document type.